# Code review: logging in a TypeScript MCP request helper

**Context.** The change adds `makeNWSRequest` to a Model Context Protocol (MCP) weather server written in TypeScript. The server uses STDIO, meaning that it exchanges JSON-RPC messages over standard input and output. The submitted error handler was:

```typescript
} catch (error) {
  console.log("Error making NWS request:", error);
  return null;
}
```

**Blocking comment.** Remove `console.log()`. It prints to stdout by default, and anything a STDIO server writes there corrupts the JSON-RPC messages and breaks the server. Switch to `console.error()`, which goes to stderr and is safe. A logging library is also acceptable if it writes to stderr or to files.

**Author's reply.** Our other server logs to standard output and works fine.

**Reviewer.** That one is HTTP-based. Standard output logging doesn't interfere with HTTP responses, so the ban doesn't apply there. It does apply to this server.

**Approved version**, matching the MCP TypeScript quickstart, where `USER_AGENT` is a constant set to `"weather-app/1.0"`:

```typescript
async function makeNWSRequest<T>(url: string): Promise<T | null> {
  const headers = {
    "User-Agent": USER_AGENT,
    Accept: "application/geo+json",
  };

  try {
    const response = await fetch(url, {
      headers,
      signal: AbortSignal.timeout(30_000),
    });
    if (!response.ok) {
      throw new Error(`HTTP error! status: ${response.status}`);
    }
    return (await response.json()) as T;
  } catch (error) {
    console.error("Error making NWS request:", error);
    return null;
  }
}
```

**Other notes.** The `fetch` call carries a timeout signal from `AbortSignal.timeout(30_000)`. A response that isn't `ok` is turned into a thrown error inside the `try`, so the `catch` block logs it and returns `null`. Callers therefore receive either the parsed JSON typed as `T` or `null`, as the return type `Promise<T | null>` declares.